The credential on a Claude Tag connector is Claude's account in that tool, not the admin's. Anyone in a Slack channel where the connector applies can use that account through Claude. For this reason an admin should connect a dedicated identity that they control and that was created specifically for the agent. A personal login should not be used, and neither should a reused shared bot key.